A reporter covering AI consultancies is puzzled: is this firm a supplier to the model maker, a buyer from it, or an ally? For Tribe AI, which builds AI products and agents for large enterprises, Anthropic's case study describes two current roles. Tribe is an Anthropic partner, and it is also a Claude customer. It proves patterns on itself first and brings them to customers afterwards. CEO Jaclyn Rice Nelson supplied the history. She said Anthropic was one of Tribe's early customers and that Tribe has used Claude since the beginning. In her words, "Tribe has gone from working for Anthropic, to working with Anthropic, to working with Anthropic's customers." The reporter can lay out those three stages in order and attribute them to Nelson.